A risk officer at a bank is asked to show, step by step, how an agent arrived at a particular output. Knowing which request triggered it is not enough. The Advanced tier of traceability in Anthropic's Zero Trust guide for AI agents calls for full provenance chains from input to output, including the intermediate steps. The organization records the complete decision history: the context the agent retrieved, the outputs of its tools and its reasoning steps. That record enables replay of agent decisions for audit and supports regulatory requirements for algorithmic explainability. It extends the lower tiers, which use request IDs (Foundation) and distributed tracing across multi-agent workflows (Enterprise). The guide treats Advanced as the baseline for highly regulated or high-risk environments.